If you're an admin and your organization's report won't show in Claude Academy, check which account Academy is connected to, because it may be a personal account or a different organization. Switch by signing out of claude.ai, signing back in with your work Claude account, and authorizing Academy again. Then click your avatar at the top right of Academy and pick the Org reports item, approving access to reports should claude.ai request it.